**I grouped our Claude API cost report by region and some spend has no region at all. I assumed everything was either US or global. Can I isolate those rows?**

Some rows have no inference region set, and there is a filter value for them. On `GET /v1/organizations/analytics/cost`, the `inference_geos[]` filter accepts three values: `global`, `us` and `not_available`. The last one matches rows where the region is unset.

```
GET /v1/organizations/analytics/cost?starting_at=2026-09-01T00:00:00Z&inference_geos[]=not_available
anthropic-beta: analytics-usage-cost-2026-08-24
```

For a per-region breakdown, send `group_by[]=inference_geo`. This Get Cost By Dimension endpoint is a beta that requires the header above and either a `read:analytics`-scoped API key or an Admin API key. It returns a 400 error to organizations with HIPAA readiness enabled.